# Worked example: running your own Docker image in a Claude Code cloud session

A team keeps its code on GitLab and publishes a build image to GitHub's container registry, ghcr.io. They want that image available in Claude Code cloud sessions that run in an Anthropic-hosted environment.

**Step 1: pick the approach.** Making their image the session's base isn't possible, because an Anthropic-hosted environment doesn't allow replacing the base image entirely. Two options remain: a setup script that installs what they need on top of the provided image, or their own image run as a container alongside Claude with `docker compose`. They choose the container.

**Step 2: check the network settings.** A new environment uses **Limited** network access with the **Allow package managers** checkbox checked, and that combination opens the default allowed domains. An organization with the unified HIPAA configuration applied follows that configuration's network access rules instead.

**Step 3: check the registry.** ghcr.io is on the default list. So are Docker's hosts (registry-1.docker.io, auth.docker.io, hub.docker.com, download.docker.com), gcr.io with `*.gcr.io`, mcr.microsoft.com and public.ecr.aws.

**Step 4: check the source hosts.** The list covers gitlab.com and registry.gitlab.com. It also covers Bitbucket (bitbucket.org, api.bitbucket.org) and many GitHub hosts, among them github.com, api.github.com, raw.githubusercontent.com, codeload.github.com, gist.github.com and npm.pkg.github.com.

**Step 5: separate pulling from running.** The team pulls the image in the setup script, because Docker images on disk carry over in the environment's cached filesystem snapshot. A running `docker compose up` stack doesn't carry over, so they start it in each session by asking Claude or with a SessionStart hook.